**Filtering only on failures misses some failed Claude Enterprise plugin scans**

A review queue that collects only plugins whose scan verdict is `fail` leaves out failed scans that were allowed in claude.ai. The Claude Enterprise Plugins API reports those under the same value it uses for findings that do not block use: a `content_scan.assessment` of `warn`. Excluding `warn` from the queue is suitable only if every failed scan allowed there is acceptable. Under either verdict, the main concern appears in `content_scan.reason`, although a scan that reported none leaves it `null`.